# Troubleshooting: Where the Workspace ID Goes in a List Sessions Request

**Situation.** You have a List Sessions command written for one cloud platform, you are adapting it for the other, and the workspace ID has no obvious place in the new command. List Sessions (`GET /v1/sessions`) is the beta endpoint of the Claude API that lists Managed Agents sessions. Besides `api.anthropic.com`, it is callable on Claude Platform on AWS and on Google Cloud (Anthropic managed).

**Cause.** The two platforms do not share a URL or an authentication method, and their curl commands put the workspace ID in different places.

| Platform | Location of the workspace ID | Variable |
|---|---|---|
| Claude Platform on AWS | `anthropic-workspace-id` header | `$ANTHROPIC_AWS_WORKSPACE_ID` |
| Google Cloud (Anthropic managed) | URL path, after `workspaces/` | `$ANTHROPIC_GOOGLE_CLOUD_WORKSPACE_ID` |

**If the target is Claude Platform on AWS,** the path is just `/v1/sessions`. Check that the command contains this line:

```bash
-H "anthropic-workspace-id: $ANTHROPIC_AWS_WORKSPACE_ID"
```

**If the target is Google Cloud (Anthropic managed),** check the path instead. It holds the workspace ID and also the project, `$ANTHROPIC_GOOGLE_CLOUD_PROJECT`. Compare your command with this complete one, which sends three headers and has no workspace header:

```bash
curl https://claude.googleapis.com/v1/projects/$ANTHROPIC_GOOGLE_CLOUD_PROJECT/locations/global/workspaces/$ANTHROPIC_GOOGLE_CLOUD_WORKSPACE_ID/invoke/v1/sessions \
    -H 'anthropic-version: 2026-10-21' \
    -H 'anthropic-beta: managed-agents-2026-04-01' \
    -H "Authorization: Bearer $(gcloud auth application-default print-access-token)"
```

**Also check the credential.** Moving the workspace ID is only part of the conversion. The AWS command is signed with AWS SigV4, and the Google Cloud command sends a Google Cloud access token as a bearer token.